**Typical savings in production**

*Benchmarks aside, what do real apps save with programmatic tool calling? I send about 30 tool definitions per request.*

Thirty falls inside a range with reported figures. Looking across production API traffic, requests carrying 10 to 49 tool definitions in their `tools` array typically save 20 to 40 percent on tokens once programmatic tool calling is enabled.

This Claude API feature lets Claude call your tools from code running in a code execution container, and it needs tool version `code_execution_20260120` or later. The tool count alone doesn't determine your result, since actual savings vary with workload shape. Parallel lookups across many items and large results that code can filter are strong fits, while strictly sequential calls are a weak one.